**I want exported Claude traces to expire sooner and be visible to fewer teammates. Is that a setting on Anthropic's side?**

Change it in your observability service. After the Claude API delivers OpenTelemetry spans to your destination, the data is held outside Anthropic by the service you chose, and that service's retention and access controls apply to it.

Spans from SDK tracing, which cover your client, take a different route. They go directly from your environment to your exporter. The API's spans travel from Anthropic to the OTLP/HTTP endpoint that you specified when you added the destination.